**What would the key even encrypt on a workspace where nothing gets stored? Asking because ours is Legacy ZDR and my manager wants CMEK on it.**

Your prompts and responses aren't there for it to encrypt, and that is why the combination isn't allowed. A customer-managed encryption key (CMEK) encrypts stored data. Under legacy zero data retention (Legacy ZDR) on Claude Platform, Anthropic doesn't store your prompts or responses, so CMEK and Legacy ZDR can't share a workspace.

A key can be attached only to a workspace with **Standard data retention** (30 days) or to one that uses Enterprise Frontier Safeguards (EFS), which is in beta. Tell your manager one more thing: after a key is attached, retention for that workspace can't be turned off.